**Install** is the control that adds a plugin in the plugins dialog of the Claude Code VS Code extension. Each plugin is installed from its own row. The sequence has three steps:

1. Type `/plugins` in the prompt box to open the plugins dialog.
2. Click **Install** on the row of the plugin you want.
3. Select a scope.

A plugin adds skills, hooks, and Model Context Protocol (MCP) servers to Claude Code.